A legal operations specialist is setting up a new laptop for a colleague and wants to know where the team's list of unresolved regulatory mismatches is read from, so she can check that the file is in place.

In the Regulatory Counsel plugin (regulatory-legal) from Anthropic's claude-for-legal GitHub repository, that list is the gap tracker, a YAML file. The plugin's `/gaps` skill, which shows gaps flagged and not yet closed, tells Claude that its first step is to read the tracker at this path:

```
~/.claude/plugins/config/claude-for-legal/regulatory-legal/gap-tracker.yaml
```

Reading the file comes before the skill's other steps, whether the user is closing a gap, risk-accepting one or asking for a report of what is open. The specialist therefore looks for `gap-tracker.yaml` in the `regulatory-legal` folder at that path.